**new to this, can I switch Claude's model from inside Slack or is that admin only?**

Channel members can do it from Slack with Claude Tag, at two levels. Ask Claude in a thread to switch models, and that thread switches. Ask Claude to make a model the channel default, and it changes the channel's **Model** setting, the one that decides which model new sessions in the channel start on.

One admin control limits this. If the scope's **Channel member edits** setting is **Block**, members can't change the channel default this way. The footer on Claude's replies names the model in use, so you can see whether the switch happened.